When someone writes the opening line of a prompt for Claude, the aim is wording so simple that the requested task cannot be read two ways. Any ambiguity about the desired action should be gone by the end of that line. In the Claude Academy course "Building with the Claude API," Anthropic names the two principles behind this aim: being clear and being direct.